One request at the top of a bulk job fails validation for an appliance repair app. The developer added it to load a long parts reference into the prompt cache ahead of the real questions, and asked for no output:

```json
{"max_tokens": 0}
```

This technique is called cache pre-warming, and the Message Batches API, which processes Messages requests asynchronously, does not support it. Each batched request must have `max_tokens` of at least `1`, and `max_tokens: 0` returns a validation error. The reason is timing: an ephemeral cache entry written during batch processing would likely expire before the follow-up request runs.

The developer should remove the warm-up request and confirm that every remaining request sets `max_tokens` to `1` or more. For shared context in a batch, the 1-hour cache duration with prompt caching is worth considering for better cache hit rates.